**What `effort_supported: true` requires**

`effort_supported: true` declares, in a `models.settings` entry on a self-hosted Claude Managed Agents server, that the model accepts an effort level. A model with no built-in levels then needs `effort_levels`, chosen from `low`, `medium`, `high`, `xhigh` and `max`. A model with no built-in default then needs `effort_default`. That default is used by sessions whose agent names no effort level, and it must be one of the values in `effort_levels`.